**Questions and answers: why League uses Claude**

League builds software for health plans and providers. These answers report what three of its leaders told Anthropic in a customer Q&A.

*Did League test Claude against its existing tools first?*
It did not, according to Signy Roland, AVP of AI Transformation. After Opus 4.5 came out in December, League realized it needed to have it and was willing to commit to a minimum spend. The company blew through that minimum very quickly.

*What reason does the CEO give for choosing Claude?*
Dan Galperin, CEO and Co-founder, pointed to end-to-end coverage of healthcare tech work, including research, brainstorming, execution, validation, design and security. He also cited the connection, using MCP, to dozens of other tools that League uses daily. Engineers now work on harder problems, he said, because League trusts Claude with the execution.

*Does anyone there use competing coding tools?*
Jordan Christensen, SVP of Data and AI Engineering, uses other agentic coding systems and platforms as well. "I always just keep coming back to the trust," he said. Each release he has picked up has allowed him to hand off a task he was still doing manually a month earlier.

*Did Claude reach any approach unprompted?*
Galperin described an exploratory session with Fable for League's automatic prompt-rewriting system. In that exploration Claude arrived at an approach matching GEPA, a published prompt-evolution technique nobody had pointed it to. It then ran the check confirming that the two were the same.

*Is use limited to engineers?*
Roland said no: "Everyone's roles are blurring." Compliance, legal, finance and the COO are coding. Claude Design, carrying League's own design system and branding, produces content for the weekly town hall and company conference, which ended the hours spent polishing decks.